A rider who already knows which kind of Uber ride they want can ask for an estimate for that product type. Saying "Book an Uber Black", for example, points the request at the Black product. Requesting estimates by specific product type is one of the listed capabilities of the Uber plugin for Claude, found in the Claude marketplace.